Staff at a logistics company use an agent that Femi built, and they report an odd dialog: when Claude wants to ask them something, they get an "Allow this action?" prompt and never see the question. Femi's handler treats every request as an approval.

In the Claude Agent SDK, approvals and clarifying questions both reach the `canUseTool` callback (`can_use_tool` in Python). Clarifying questions come with the tool name `AskUserQuestion`, so the callback should branch on that name:

```python
async def can_use_tool(tool_name: str, input_data: dict, context):
    if tool_name == "AskUserQuestion":
        return await handle_clarifying_questions(input_data)
    return await prompt_for_approval(tool_name, input_data)
```

Both `handle_clarifying_questions` and `prompt_for_approval` are functions that Femi implements himself: the first collects answers from the user, and the second handles other tools normally. In TypeScript the check is `toolName === "AskUserQuestion"`.